Correct on one model, deprecated on another and a 400 on a third: a single extended thinking setting meets all three outcomes on the Claude API. It is the right choice before Claude 4.6, it is deprecated for Sonnet 4.6 and Opus 4.6, and it is rejected outright by Opus 4.7+, Sonnet 5+ and Fable / Mythos 5/5.1/5.2, where it was removed. The setting reserves a token budget for reasoning, and the Anthropic PHP SDK spells it as the `enabled` type with `budgetTokens`.

```php
thinking: ['type' => 'enabled', 'budgetTokens' => 2048],
```